**Q: To keep things simple, I was going to have the same Claude model produce the eval answers and then grade them. Fine?**

It's generally best to avoid that. An LLM judge is a second model that checks an answer and decides whether it's right, and the recommended practice is to pick a judge that differs from the model that wrote the output being graded. If your eval compares several models, consider which one produced each answer when you choose the judge. Using a different model is one of two practices that help make a judge reliable. The other is grading a handful of saved answers by hand and comparing your grades with the judge's verdicts.